Step 2 of Task 5 (Report Assembly) in the initiating-coverage skill is the table extraction step. The skill belongs to the equity-research plugin in Anthropic's anthropics/financial-services GitHub repository. In this step Claude is told to use its XLSX skill, which reads data from Excel files, to pull tables out of the `[Company]_Financial_Model_[Date].xlsx` workbook. The instruction is to create all 12-20 tables for the report with proper formatting. Five of them are named individually as Tables 1 through 5, and another 7-15 are grouped as additional tables.